A backend developer has crammed model name, folder and context usage into one long line at the bottom of Claude Code, and she finds it hard to scan. She would prefer project details on one row and usage on another.

Claude Code's status line, the bar that shows the output of a configured script, accepts more than one line. Each `echo` or `print` statement displays as a separate row, so a Bash script with two `echo` calls produces two rows:

```bash
#!/bin/bash
input=$(cat)
MODEL=$(echo "$input" | jq -r '.model.display_name')
DIR=$(echo "$input" | jq -r '.workspace.current_dir')
PCT=$(echo "$input" | jq -r '.context_window.used_percentage // 0' | cut -d. -f1)
echo "[$MODEL] ${DIR##*/}"
echo "${PCT}% context"
```

The script reads the JSON session data that Claude Code sends on stdin. Splitting the output across rows takes no extra setting under `statusLine`; the additional print statement is enough.